**Design note: what a marketing team keeps in Claude Tag channel memory**

Channel memory is where Claude Tag keeps what it has been told to remember for a Slack channel. A message that begins `@Claude remember for this channel:` saves its content there. The entry belongs to the channel, so it applies in everyone's threads and not just in those of the person who saved it. An intake channel, where other teams post requests for marketing, benefits from two kinds of entry.

**A standing role** describes how Claude handles requests as they come in, which removes the need to prompt it afresh each time:

```text
@Claude remember for this channel: when someone tags you on a request, answer it from the brand guidelines and the marketing process docs, name the doc you used, and route anything the docs don't cover to the right owner with a one-line summary.
```

**A saved answer** covers a question that has no doc to cite. A teammate answers it once in a thread, and if it is going to come up again, someone tells Claude to keep it:

```text
@Claude remember for this channel: conference sponsorships are capped at $5,000, and the events lead approves each one.
```

Whoever asks next receives the answer from channel memory and does not wait for the team.

Saved answers need maintenance when a policy changes. If the sponsorship cap or its approver changes, review the entries with the message below, then tell Claude to update the one that is out of date:

```text
@Claude what do you remember about this channel?
```